**Functions missing from the sample `calculator` tool**

The sample `calculator` in the Claude Cookbook "Tool evaluation" notebook (Python, September 10, 2025, agent loop set to `claude-sonnet-4-6`) handled basic arithmetic expressions but lacked many common functions. It did not support `round()`, `int()`, `sum()` or `std()`. Logarithms were also unavailable under the names `log`, `log10` and `ln`, and so were `math` library functions. The agent tried these while solving evaluation tasks and received errors.